A property management firm reaches its maintenance request tools from Claude through one server. A developer has an empty second machine and needs to know what folder layout and settings it starts with.

For an added Docker Compose host on an MCP tunnel in Claude Enterprise, the first step is a deployment directory with a `.env` file. The values come from the `.env` file on the first host, the one set up first. `PROXY_IMAGE` carries the `tunnel-gateway` image digest and `TUNNEL_CLIENT_IMAGE` the `tunnel-client` digest.

```bash
mkdir -p mcp-tunnel/config && cd mcp-tunnel
cat > .env <<'EOF'
TUNNEL_ID=tnl_01...
TUNNEL_DOMAIN=abc123.tunnel.anthropic.com
PROXY_IMAGE=us-docker.pkg.dev/anthropic-public-registry/images/tunnel-gateway@<gateway-digest>
TUNNEL_CLIENT_IMAGE=us-docker.pkg.dev/anthropic-public-registry/images/tunnel-client@<client-digest>
EOF
sudo install -d -m 0700 -o 65532 -g 65532 data
```

The last line creates `data` with mode `0700` and owner and group `65532`. If this machine already runs a stack from `mcp-tunnel`, the developer picks another install name.